Inspect, the background agent Ramp built for internal use, accepts work from several of the company's systems. CTO Rahul Sengottuvelu said in Anthropic's "Office Hours with Boris Cherny" interview that Ramp employees can ask it to solve a support ticket or fix a GitHub issue. They can also ask it to look at a Sentry error, a Linear ticket or a Zendesk ticket, "whatever it may be."